**Questions and answers: choosing context-management features for a Claude API agent**

*Should a long-running agent turn on compaction, tool-result clearing and memory together?*

Not automatically. The Claude Cookbook's context engineering notebook (March 20, 2026) treats them as three primitives for three separate problems. Compaction compresses conversational history, tool-result clearing drops re-fetchable tool output, and the memory tool persists knowledge from one session to the next. The place where an agent's context growth originates determines which ones matter. Layering all three covers more of the problem, but it also adds more settings to tune and more interactions to trace.

*Is there a case where the memory tool makes an agent worse?*

Yes. If every session should start fresh, leave memory out. A user-facing chatbot whose conversations are meant to be independent is an example: memory would carry state across sessions that the product does not want.

*Is tool-result clearing the only way to handle oversized tool output?*

No. Programmatic tool calling (PTC) takes a different approach. The tools run inside a model-authored program, so large results never enter the context window in the first place. Clearing acts later: the results enter context, and old ones are dropped afterward while the record of the call remains.

*How is clearing different from compaction, if both shrink the window?*

Clearing removes only tool results and is lossless as long as the tool can be called again. Compaction replaces an entire run of turns with a summary, and the summarizer prompt determines what survives.